# How to handle custom tool calls in Managed Agents sessions on Amazon Bedrock

In the beta Managed Agents API on Amazon Bedrock, `GET /anthropic/v1/sessions/{session_id}/events` returns several kinds of agent activity. `agent.message` holds the agent's reply. `agent.tool_use` marks a call to a built-in agent tool, `agent.mcp_tool_use` marks a call to a tool from an MCP server, and `agent.custom_tool_use` marks a call to a custom tool, which your client executes. These steps cover that last type.

**1. Check for `evaluated_permission`.** If the field is present, act as soon as the event arrives:

- `allow`: run the tool, then send `user.custom_tool_result`.
- `ask`: send `user.tool_confirmation`.
- `deny`: leave the tool unrun.

Don't hold off until `session.status_idle` in this case. A session that has other work to do remains `running`, so the idle event for this call may arrive much later or may never arrive.

**2. If the field is missing, wait.** No decision has been shown, and the server may have refused the call. Run the tool only after a `session.status_idle` event includes the call's id in `stop_reason.event_ids`. That rule holds even when the wait is long or the id never shows up.

**3. Watch for calls that the server closes.** With or without `evaluated_permission`, the server can end a call before you answer it, at an interrupt for example. The sign is a result for the `agent.custom_tool_use` id that your client never sent, appearing on the thread that made the call. From then on the call is finished. Don't start the tool, stop it if it is already running, and send nothing further for that id.